Anthropic can stop calling a Claude Enterprise organization's AI security server, the HTTPS service that issues allow or deny verdicts, after sustained failures that are attributable to it. During that state the failure handling setting applies to all requests, so they are all blocked or all let through uninspected, depending on what the organization chose. Recovery can be automatic once verdicts start coming from the server again. The Inference hooks mechanism responsible is the circuit breaker.